One row per model and day with usage, ordered from the largest `total_tokens` down, is the result of grouping by model and bucketing by day in Claude Platform's beta Usage and Cost Analytics API. Each row offers `row.starting_at`, `row.group.model` and `row.usage.total_tokens`. For the first week of September 2026, the Python SDK request is:

```python
import anthropic

client = anthropic.Anthropic()

rows = client.beta.organization.analytics.usage.list(
    group_by=["model"],
    time_bucket_width="1d",
    starting_at="2026-09-01T00:00:00Z",
    ending_at="2026-09-08T00:00:00Z",
)
```

The method doing the work is `client.beta.organization.analytics.usage.list`.